A water-utility reporting service turns meter readings into nightly summaries with Claude, and its users never type anything to the model. Its developer is about to follow a friend's setup notes for letting clients ask Anthropic to stop retaining data.

Those notes describe the standard path, where end customers apply to Anthropic for zero data retention (ZDR) on Covered Models from an enrollment link. Some cases branch off. Because its end users can't direct or prompt the model, this service reads "If your end users can't direct or prompt the model" first. A vendor on a cloud platform starts with "If you use a cloud platform." One that checks and marks end customers itself follows "Check which end customers are eligible" instead. When a customer also wants Enterprise Frontier Safeguards, ZDR goes through the application path, and the rest follows "Onboard a customer who applies to Anthropic."